**Q: We run Claude Code on Vertex AI. I assumed each engineer always has to authenticate with their own gcloud credentials. Is that still the only way?**

Not for every organization. On December 8, 2026, Claude Code 2.1.340 added Google sign-in to the `/login` command. Two conditions apply: your organization must use Vertex AI, and it must be managed in Anthropic's Enterprise Admin Console. Where both are true, the Google sign-in is used instead of the engineer's own gcloud credentials. To try it, confirm the installed version with `claude --version`, then run `/login` inside Claude Code.